**Odd one: most of my PDFs are embedded in `report.html`, but a few big ones are just links. Did I break something?**

Probably not, because the full report viewer for Claude API eval hill-climbing applies a size threshold. Attachment files under about 2 MB are inlined into `report.html`. Larger files stay as download links, which keeps the report from ballooning in size. Check the PDFs that appear as links: if they are above roughly 2 MB, you're seeing the intended behavior. The figure is approximate, so don't treat it as an exact byte boundary for files that land close to it.